**Question:** Writing a config validator. Need the exact model IDs that accept adaptive thinking on the Claude API.

**Answer:** Eighteen models support adaptive thinking, the mode where Claude determines per request whether and how long to think. By family:

- **Opus:** `claude-opus-4-6`, `claude-opus-4-7`, `claude-opus-4-8`, `claude-opus-5`, `claude-opus-5-5`, `claude-opus-5-6`
- **Sonnet:** `claude-sonnet-4-6`, `claude-sonnet-5`, `claude-sonnet-5-5`, `claude-sonnet-5-6`
- **Fable:** `claude-fable-5`, `claude-fable-5-1`, `claude-fable-5-2`
- **Mythos:** `claude-mythos-preview`, `claude-mythos-5`, `claude-mythos-5-1`, `claude-mythos-5-2`
- **Haiku:** `claude-haiku-5-5`

Match on the full ID rather than the family name. Haiku shows why: `claude-haiku-5-5` is the only Haiku model among those supported.